**During grading, my Managed Agents session keeps sending `span.outcome_evaluation_ongoing` events with almost nothing in them. Am I missing a field or a setting?**

You're seeing the event as intended. In Claude Managed Agents (beta), `span.outcome_evaluation_ongoing` is a heartbeat that carries `outcome_id` and is emitted while the grader runs. The grader is the independent context that scores each iteration of the agent's work against the rubric you supplied in `user.define_outcome`.

Its reasoning is opaque: the client can see that the grader is working but not what it is thinking. Treat the heartbeat as a liveness signal, for example to keep a "grading in progress" indicator on screen. To learn how the iteration was judged, wait for `span.outcome_evaluation_end`, which carries the `result` and a text `explanation`.